**How to prepare listing assets for an MCP App in the Claude Connectors Directory**

An MCP App is a remote MCP server that surfaces interactive UI. It is submitted as a remote server through the developer portal at claude.ai/directory/manage, which is open to anyone on a paid Claude plan. Collect the materials before opening the portal.

1. **Gather the basics.** Have your documentation URL, your privacy policy URL and the connector's icon at hand. An MCP App adds carousel screenshots to that set.

2. **Get the template if you want one.** A carousel template is part of the Anthropic MCP Apps Figma community file: https://www.figma.com/community/file/1597641111449594397/mcp-apps-for-claude.

3. **Capture 3–5 images.** Export each one as a PNG that is at least 1000px wide. Any aspect ratio works. Video and GIF files aren't accepted.

4. **Crop to the app response.** The prompt must stay out of the image, so trim away everything except what the app rendered.

5. **Write down the prompts.** Each screenshot is paired with its prompt text, which you provide separately. Note which prompt produced which image as you capture them.

6. **Skip the mobile set.** A single batch covers all surfaces, and separate mobile assets aren't required.

7. **Draft the detail card description with care.** You write this text yourself in the submission portal, and Anthropic can't edit it. The disclaimer that appears on connector cards works the other way: it is general text, and partners cannot customize it.

With these in place, open the portal, select **Submit new**, and choose **MCP connector**.